With the Sazabi connector, Claude can look up a user's open issues and incidents, and each comes with its root-cause analysis. The same connector lets Claude explore the user's projects, dashboards and connected data sources. These abilities are listed on the Claude marketplace page for Sazabi, an AI-native observability and security platform that investigates detected problems to find their root cause.